Priya manages a platform team that runs some agents in Claude Tag and others on Claude Managed Agents. She wants to know whether both groups can stop sharing one API key, and whether she has to ask anyone first.

The answer differs by product. Anthropic's changelog announced on December 8, 2026 that Workload Authorization Grant (WAG) became available in beta. WAG is an open standard built on OAuth that gives each agent its own short-lived credential. For Claude Tag it is in public beta, and Priya's team starts by connecting its OAuth authorization server under Admin settings > Claude Tag > Federated agent access. For Claude Managed Agents it is in private beta, so her team has to request access before those agents can use it.